An operations engineer at a bike-rental company feeds Cowork activity into her monitoring stack and alerts when a weekly cloud job produces no events. After the company added its own encryption key, the alert fires every week although the job's results appear.

The missing events are expected. On Claude Enterprise with a customer-managed encryption key (CMEK), OpenTelemetry export from Cowork sessions in the cloud is off. Within the unified Claude experience, which brings chat and Cowork together, this reaches two more cases: cloud runs of scheduled tasks, and whichever part of a chat runs in the cloud.

Her weekly job is a scheduled task running in the cloud, so nothing from it is exported through OpenTelemetry. She should remove that alert or base it on something else, such as the output the job delivers, because silence in this export says nothing about whether the run happened.